**Linking several Claude calls into one traced conversation**

A conversation with Claude often takes several requests. To tie them together in OpenTelemetry, give the Anthropic SDK a shared ID, which it records under `gen_ai.conversation.id`. No ID is set unless you provide one. The option that carries it is `conversation_id`; Go developers call `option.WithOpenTelemetryConversationID()`, Rust developers call `.conversation_id()`, C# has `ConversationId`, and TypeScript, Java and PHP have `conversationId`.